**A `404` in the logs followed by a brand-new thread**

This pair of events on the Claude API can point to a change in end-customer attribution. A request tried to continue a message thread while switching to or from a `passthrough` user profile ID, whether the other side of the switch was a different ID or no ID at all. The API answered `404`. What came next was the work of the SDK thread helper, which replays the conversation in a new thread after that error.